"Model Context Protocol" is a 12-lesson module of the Claude Academy course "Claude with Amazon Bedrock". It presents the Model Context Protocol (MCP) as the protocol for building modular AI applications. Learners define custom tools and resources, implement MCP servers and clients, and handle the full integration lifecycle.